`error_code` is the field that names what went wrong when the Claude API's web fetch tool fails. It belongs to a `web_fetch_tool_result_error` object, which fills the `content` of the `web_fetch_tool_result` block in place of a fetched document. The API request still completes with HTTP status 200, and the turn does not end: Claude is handed the error result and keeps going.

```json
{
  "type": "web_fetch_tool_result",
  "tool_use_id": "srvtoolu_a93jad",
  "content": {
    "type": "web_fetch_tool_result_error",
    "error_code": "url_not_accessible"
  }
}
```